**Blocking a command without a permission prompt in Claude Code**

Sometimes a mod should stop a command outright, with no prompt shown to the user, while telling Claude what to do next. In Claude Code, a JavaScript hook on the `tool.call` event achieves that by skipping the call to `next` and returning an object with a `deny` field. Claude reads that message, so wording such as "Push to a new branch instead" is more useful than a bare refusal.

```javascript
return { deny: 'Force pushes are not allowed in this repository. Push to a new branch instead.' }
```